**Is there a rename call for memories?**

*Looked through `client.beta.memory_stores.memories` in Python for a move or rename method. Am I supposed to delete the memory and recreate it elsewhere?*

That isn't necessary. In Claude Managed Agents memory stores (public beta, collections of text files that persist across sessions), renaming is done with `memories.update`. Identify the memory by its `mem_...` ID and supply the new `path`:

```python
client.beta.memory_stores.memories.update(
    mem.id,
    memory_store_id=store.id,
    path="/archive/2026_q1_formatting.md",
)
```

You can pass `content` in the same call to change both at once. The destination has to be free: renaming onto an occupied path returns `409` with `memory_path_conflict_error`, the same error that `memories.create` returns when a memory already exists at its path.